**Which Claude models can summarize old turns and keep new ones?**

Haiku users have a single choice for summarizing early turns while resending the latest ones unchanged: `claude-haiku-5-5`. Sonnet has four (`claude-sonnet-5-6`, `claude-sonnet-5-5`, `claude-sonnet-5`, `claude-sonnet-4-6`) and Opus six (`claude-opus-5-6`, `claude-opus-5-5`, `claude-opus-5`, `claude-opus-4-8`, `claude-opus-4-7`, `claude-opus-4-6`). Mythos contributes `claude-mythos-5-2`, `claude-mythos-5-1`, `claude-mythos-5` and `claude-mythos-preview`, and Fable adds `claude-fable-5-2`, `claude-fable-5-1` and `claude-fable-5`. These are the models that support keep-tail compaction on the Claude API, in beta with the `compact-2026-09-04` header; other platforms may carry only some of them.